**Before stepping down a Claude model tier, check the newer generation**

Dropping to a lower model tier looks like the obvious way to cut Claude API spend, but a product running a generation-old Claude model has another option to test first. A newer model that finishes in fewer turns can cost less end to end, and it can also be set to spend fewer thinking and tool-use tokens. That combination may turn out cheapest of all. Measure the newer model with a reduced `effort` setting, where the model supports it, and only then consider a lower tier.